How do you let a sandbox talk to Claude without letting it make arbitrary API calls? A team building a contract-bidding assistant for builders faces that question. Its agent reads documents from outsiders, and its sessions run in self-hosted sandboxes on Claude Managed Agents (beta). Code in such a sandbox could call `api.anthropic.com` with a Developer API key of its own and use a feature that contacts other servers, such as the MCP connector, to send data out. A host allowlist doesn't help, since it governs destinations rather than content.

The remedy has two parts:

1. Place a proxy outside each sandbox, and have it forward only that session's calls to the API.
2. Block every other route to the API.

The NVIDIA OpenShell sandbox example shows this with a spawn script, a script that launches one sandbox per session. It lives in `anthropics/claude-quickstarts` under `managed-agents/self-hosted-sandboxes/openshell`.